**`.claude/approvals.yml` in Claude Approvals**

`.claude/approvals.yml` is the policy file for Claude Approvals. It settles two questions about a pull request: who has to approve it, and when Claude may approve it. The file is written as a list of rules. Every rule names a set of files under its `paths` key and then states what a pull request needs when it changes those files, for example how many people have to approve.